Nothing unusual appears in the replay tests for a beekeeping advice app: every request to Claude succeeds, and no response mentions discarded reasoning. The developer concludes that the app never alters past turns. That conclusion needs one more check first.

Claude reports dropped `thinking` blocks (its earlier reasoning, replayed with the conversation) in the response field `input_transformations`. The field is present only when the beta `thinking-binding-controls-2026-08-01` actually reaches the platform. Without it, drops are silent, so a quiet log is no evidence of a clean history.

On the Claude API the beta travels as a header:

```
anthropic-beta: thinking-binding-controls-2026-08-01
```

The developer should confirm that the name arrives in the form the platform reads. Amazon Bedrock's InvokeModel API takes it from the body's `anthropic_beta` array rather than from a header, and Google Cloud reads only one `anthropic-beta` header and ignores the rest.